The decision guide in the App Types reference of the partner-built Zoom plugin for Claude maps needs to Zoom app types, and two of its rows concern API calls. For calling APIs for one's own account from a backend, it recommends Server-to-Server OAuth. For calling APIs on behalf of users, it recommends a General App with either Admin or User OAuth.